A tutoring marketplace's dashboard is getting two buttons beside each finished agent run, labelled "Remove" and "File away". The developer has wired both to the same function and is looking for a flag that switches between the behaviours.

In the Python SDK for Claude Managed Agents, these are two distinct methods on `client.beta.sessions`: `delete` deletes a session, and `archive` archives it. Each takes the session's ID as `session_id`. Session IDs start with `sesn_`, as in `"sesn_011CZxAbc123Def456"`, and the value is available as `session.id` on the object returned when the session was created.

```python
def remove(session_id):
    client.beta.sessions.delete(session_id=session_id)

def file_away(session_id):
    client.beta.sessions.archive(session_id=session_id)

file_away("sesn_011CZxAbc123Def456")
```

Each button's handler calls its own method with the ID of the row that was clicked.